**Q: What values do `memory` and `effort` take on a subagent? I thought effort was only low, medium or high.**

There are more options than those three. In the TypeScript Agent SDK, the `effort` field of an `AgentDefinition` sets the agent's reasoning effort level, and it accepts `"low"`, `"medium"`, `"high"`, `"xhigh"` or `"max"`. An integer works in place of a named level. The `memory` field chooses the agent's memory source, with three possible values: `'user'`, `'project'` and `'local'`. Both fields are optional, and their types are:

```typescript
memory?: "user" | "project" | "local";
effort?: "low" | "medium" | "high" | "xhigh" | "max" | number;
```